**Architecture decision record: prompt caching policy for a shared Claude API agent library**

**Context.** Several teams run agent loops through one internal library that builds Claude API requests. Each request holds a large static system prefix and a conversation that grows every turn. The API offers two ways to set cache breakpoints: explicit `cache_control` markers on content blocks, and automatic caching through one top-level `cache_control` field. Both may appear in the same request.

**Decision.** The library marks the last block of the static system prefix explicitly and adds the top-level field for the conversation tail.

```json
"cache_control": {"type": "ephemeral"},
"system": [
  {"type": "text", "text": "<static system prefix>", "cache_control": {"type": "ephemeral"}}
]
```

**Rationale.** The system prefix is the costly part that all turns share. Its own marker guarantees a place to read it from cache, and nothing that occurs further down in `messages` removes that read point. The automatic breakpoint handles the part that keeps growing.

**Consequences.**

- A request has 4 breakpoint slots. The system marker uses one and automatic caching uses another, so calling teams may add at most two markers. A request with 4 explicit markers plus the top-level field returns a 400 error.
- The other documented 400 for this combination is an explicit marker on the last block with a TTL (cache lifetime) different from the top-level field's. The library validates both conditions before sending.
- Automatic caching is missing on some models and platforms, and those reject the top-level field. The library keeps a per-target setting. Where the feature is absent it omits the field and places an explicit marker on the last content block of the newest turn instead.